**Q: I connected a single Outreach account through Zapier and calls still fail. What is this error about?**

```
No default connection is set for Outreach, which is required before running
its actions.
```

According to the build-connector skill in Anthropic's small-business plugin, Zapier requires a default connection for an app before any of its actions can run, even when only one connection exists. This is by design: Zapier makes the owner choose consciously instead of picking silently when multiple accounts exist. To fix it, call `list_zapier_connections` to find the `connection_id`, then call `manage_zapier_connections` again with that value as `default_connection_id`. The skill notes that the message names its own fix and shouldn't be treated as a dead end.